To peek at what the server really sent, a developer on a meal-kit support bot wrote custom HTTP code that duplicates each Claude API call outside the SDK. The workaround is unnecessary, because response structs in the Anthropic Go SDK already expose their raw JSON as strings, undocumented properties included.

The right call depends on how much is wanted. Below, `message` is a response struct, such as the value that `client.Messages.New()` returns, and `my_field` stands in for a real property name.

```go
whole := message.RawJSON()                          // the entire response
id := message.JSON.ID.Raw()                         // a property the struct defines
extra := message.JSON.ExtraFields["my_field"].Raw() // a property the struct lacks
```

`RawJSON()` covers everything. A defined property has its own entry under `JSON`, and `Raw()` on that entry yields its text. Anything the struct has no field for is looked up by name in `ExtraFields`.